**I slice my agent's history at a fixed offset before compacting with Claude. What changes now that I've added tools?**

A fixed offset can land in the middle of a tool exchange, so check the position before you use it. In keep-tail compaction (beta, header `compact-2026-09-04`), messages before your cut are summarized and messages from the cut onward are kept verbatim. With tool use, each tool call has to sit on the same side of the cut as its result: both summarized or both kept.

One outcome is a hard failure. When the messages in a compaction request end in an `assistant` turn whose tool call has no result yet, the Claude API rejects the request. Move the cut to a place where no tool call is left open.